**Prototyping control system software with no Python experience**

A classroom development specialist who had no experience with Python still managed to prototype control system software. One week after the tool became available, a monitor outside a conference room was already announcing a "Claude Code session on writing Extron control system software," as Andrew Joncas, Syracuse University's Assistant Vice President of Enterprise Data and AI, remembered it. Anthropic's case study reports this as part of the immediate uptake of Claude Code at Syracuse among developers and non-developers alike.